**Code review: a Claude Code user settings file**

The author wanted custom spinner words, a refreshing status line below the prompt, colorblind-friendly colors, and plain-text diffs for a screen reader. The draft `~/.claude/settings.json` was:

```json
{
  "spinnerVerbs": { "mode": "replace", "verbs": [] },
  "statusLine": {
    "command": "jq -r '.model.display_name'",
    "refreshInterval": 0
  },
  "theme": "colorblind",
  "syntaxHighlightingDisabled": false
}
```

**`spinnerVerbs`.** This key changes the verbs the spinner rotates through during a turn. With `"replace"` and an empty `verbs` array, Claude Code keeps its built-in verbs, so the draft changes nothing. List some strings. Use `"replace"` to see only those, or `"append"` to add them to the built-in set.

**`statusLine`.** The object needs `type` set to `"command"` beside the `command` string. `refreshInterval` counts seconds between periodic re-runs and has a minimum of `1`, so `0` is out of range. The other optional fields are `padding`, a number of characters, and the Boolean `hideVimModeIndicator`, which hides the built-in vim mode indicator when a script renders `vim.mode` itself.

**`theme`.** `"colorblind"` is not one of the values. The colorblind-friendly themes are `"dark-daltonized"` and `"light-daltonized"`. The remaining built-ins are `"dark"`, `"light"`, `"auto"` (which follows the terminal's light or dark background), and `"dark-ansi"` and `"light-ansi"` (which use only the terminal's ANSI palette).

**`syntaxHighlightingDisabled`.** `false` is the default and leaves by-language coloring on. `true` shows diffs, code blocks and file previews as plain text, which helps when the colors slow a screen reader or clash with the terminal theme.

Revised file:

```json
{
  "spinnerVerbs": { "mode": "replace", "verbs": ["Pondering", "Crafting"] },
  "statusLine": {
    "type": "command",
    "command": "jq -r '.model.display_name'",
    "refreshInterval": 1
  },
  "theme": "dark-daltonized",
  "syntaxHighlightingDisabled": true
}
```